**One-hour or 28-hour Microsoft Graph tokens**

By default, the Microsoft 365 connector in Claude Desktop on 3P (third-party) asks for Graph tokens valid for up to about 28 hours and revocable within minutes. Network-based replay protection depends on the tenant: an out-of-network token is cut off only where a Conditional Access policy covers IP named locations or Global Secure Access compliant networks. An administrator who prefers one-hour tokens changes `enabled` to `disabled`, which makes users sign in again. The attribute is `continuousAccessEvaluation` on the `microsoft365` entry in `managedMcpServers`.

```json
{
  "continuousAccessEvaluation": "disabled"
}
```